The reproducibility test in Anthropic's Claude Science adoption roadmap is the third pilot metric, and the one the roadmap describes as specific to Claude Science. A team takes an artifact produced in week one of the pilot, hands its provenance bundle to a different scientist in week four, and confirms that this scientist can re-run it cold. The other two pilot metrics are cycle time and keep-rate.